**Worked example: sizing the blast radius of two agents**

Suppose a team runs two agents and applies the reasoning of Anthropic's guide "Zero Trust for AI Agents." Agent A has read-only access to a single database. Agent B has administrative access to cloud infrastructure.

**Step 1: Measure exposure.** Blast radius is the guide's term for the potential damage if something goes wrong. By that measure Agent A's blast radius is small and Agent B's is enormous.

**Step 2: Allocate effort.** The guide says security investment should match this exposure, so Agent B receives the larger share. Agent A still counts, because the "design for breach" posture means assuming that at some point every agent's blast radius will be tested.

**Step 3: Check the links between agents.** Now suppose the two agents communicate. The guide warns that multi-agent coordination creates trust relationships that attackers can use, compromising one agent and pivoting through others. An attacker who takes over Agent A could potentially reach, through Agent B, systems that Agent A cannot access directly.

**Step 4: Trim each tool.** The team then applies least agency, which restricts what each agent tool can do. The guide's practical examples serve as a template. Queries from a database tool stay read-only, an email summarizer is given no rights to send or delete, and an API is held to minimal CRUD (create, read, update, delete) operations. Agent A already fits the first example.